**Our app forwards whatever customers type into a Claude Managed Agents session. Will `auto` know those words aren't mine?**

It won't. The `auto` permission policy lets the server evaluate each tool call, and it reads text in a `user.message` event or a `user.define_outcome` description as the developer's intent. Untrusted end-user input relayed in either place is read that way too, and it can get a call allowed.

Put `always_ask`, which pauses until you send a `user.tool_confirmation`, on the tools that you would not let that end user run without review:

```json
{
  "type": "agent_toolset_20260401",
  "default_config": { "permission_policy": { "type": "auto" } },
  "configs": [
    { "name": "bash", "permission_policy": { "type": "always_ask" } },
    { "name": "web_fetch", "enabled": false },
    { "name": "web_search", "enabled": false }
  ]
}
```